# Walkthrough: choosing cache marks in an appliance-manual assistant

An assistant built on Claude Opus 5.6 answers repair questions from product manuals and cites the passages it used. Its Claude Messages API request is examined here piece by piece to see where `cache_control`, the prompt caching marker, can go.

1. **A parts-lookup tool in `tools`.** Tool definitions are cacheable.
2. **Instructions in `system`.** Content blocks in this array are cacheable.
3. **The manual, as a document block in a user turn.** Documents and images are cacheable in user turns. This block is also the route to caching with citations, because the top-level document that supplies the cited material can be cached.
4. **Earlier questions and answers.** Text blocks qualify in user and assistant turns, as do tool use and tool result blocks.
5. **Citations attached to an answer.** These are sub-content blocks and can't be cached directly. The top-level block is the thing to cache.
6. **Thinking blocks.** `cache_control` can't cache one directly, though it can be cached along with other content from a previous assistant turn.
7. **An empty text block left by a template.** It can't be cached.

Each eligible element can be cached through an explicit mark or through automatic caching, which uses one top-level `cache_control` field.

Separate breakpoints after the tool, the instructions and the manual are reasonable here, and a request may hold up to 4. They carry no charge, since cost depends on the content cached and read. Their value is that each section can be cached independently.

That independence matters if a user disables citations. The toggle modifies the system prompt, so the system and messages caches are invalidated and the tools cache remains valid.